**Q: Where should the approval gate live: in a separate `request_approval` tool I wrote, or on the deploy tool? Claude Managed Agents, async tools enabled.**

**A:** On the action itself. With async tools in Managed Agents (beta, header `managed-agents-2026-04-01`), a custom tool that asks a person for approval doesn't stop the agent's other work. The agent calls tools from scripts and can continue while your approval tool waits, so the deploy could run first. You have two ways to attach the gate to the action:

- Set the `always_ask` permission policy on the tool that performs the action.
- Check the approval in your own code that performs the action.

A custom tool's result isn't proof of approval either, because a script with access to a suitable credential can send that result itself.